**Ten seconds seems awfully tight for a Zoom Meeting SDK signature. Won't it expire before my user gets into the meeting?**

The Zoom plugin in Anthropic's knowledge-work-plugins repository says the window is enough. Its Meeting SDK authorization reference explains that a 10-second expiry is sufficient because the token is generated just before the user joins the meeting. The signature is a JWT (JSON Web Token) whose `exp` claim, the expiration timestamp, is set with `Math.floor(Date.now() / 1000) + 10`. That reasoning depends on timing: your server should create the signature right at the point of joining, since one created well ahead of time would already be past its `exp`. The plugin recommends the short lifetime for security.